**How do I see per-region bucket status for Claude on Google Cloud's Agent Platform?**

Call the Claude API's beta Get Google-Managed Project Data Controls endpoint (`GET /v1/organizations/providers/google/projects/{project_number}/data_controls`, beta header `google-managed-data-controls-2026-09-01`) and look inside `storage`, the customer-owned storage control. When that control has `"type": "enabled"`, it contains a `status` map keyed by region code, such as `us` or `eu`. Each entry has a `type` of `not_configured`, `pending`, `active`, `failed` or `suspended`.

Don't hard-code the list of keys. A region that your organization is not offered may have no entry at all, and Anthropic may add regions, so iterate over whatever the map contains.